An OpenTelemetry trace may show Anthropic SDK spans detached from your application's spans, or a tool's own spans detached from the SDK's tool span. Begin by making the SDK call while inside a span that your code started, then review how the tracer provider was registered. Go has one more requirement for tools executed by the tool runner: any span the tool creates must be started from the context the runner hands it, the `ctx` value.